**Anthropic Human Review: how each interface turns it off**

Anthropic Human Review must be off for Enterprise Frontier Safeguards (EFS), a beta feature, and your own team then reviews the workspace's Safety Cases. The Claude Console handles this when you save a workspace with a customer-owned bucket, and the change can take up to 2 hours. The Admin API doesn't turn it off through an attach alone. There, you set `inference_data_privacy.human_review` to type `disabled` yourself, as `"human_review": {"type": "disabled"}`.